**Some `left_click` calls in my logs carry a `ref` and others carry `x` and `y`. Am I mixing two API versions?**

No, both come from the same toolset. In the Claude API's browser use tool (`browser_toolset_20260801`), member tools that act on a location receive a `target` object with one of two shapes, and `target.type` tells you which arrived. A `RefTarget` names an element that `read_page` or `find` returned. A `CoordinateTarget` gives integer `x` and `y` values in viewport pixels.

```json
{ "target": { "type": "ref", "ref": "ref_2" } }
```

```json
{ "target": { "type": "coordinate", "x": 412, "y": 96 } }
```

When the member tool tables list a parameter's type as `Target`, that parameter accepts either shape. Your click handler should therefore branch on `type`.